**Decision guide: which Claude plans get the new Claude in Chrome side panel**

Anthropic changed the Claude in Chrome side panel so that opening it places the user in a Claude Cowork session, with that user's skills and connectors available in the browser. Access depends on the plan. The cases below describe the position when Anthropic announced the change.

**If you are on Ultra, Max, or Team.** The new side panel was available on these three plans at the announcement. Opening it starts you in a Cowork session that can draw on your skills and connectors.

**If you are on Pro.** Anthropic said the new side panel was rolling out to the Pro plan. It listed Pro separately from the three plans on which the panel was already available.

**If you are a user on an Enterprise plan.** Claude in Chrome is turned off at the start on Enterprise plans. The person who can switch it on is an admin.

**If you are an Enterprise admin.** You have two choices to make. The first is whether to turn Claude in Chrome on, since the plan begins with it off. The second is whether to limit it: an admin can restrict Claude in Chrome to approved domains.